To learn the right domain and ID for a Claude Enterprise MCP tunnel install that stored a wrong value, ask someone with the Owner or Primary Owner role to read them. The values appear on the correct tunnel's page in claude.ai. That page is reached through **Organization settings > Tunnels**, at https://claude.ai/admin-settings/tunnels, and the values found there replace the wrong ones in the install's configuration.